**Questions and Answers: Claude Adoption Among Clay Customers**

Clay is an AI-powered platform for personalized sales outreach. These answers draw on Anthropic's case study of the company.

*When did Clay customers get access to Claude?*
Clay added Claude in April. Adoption began at a high level and, as the case study reported, had risen steadily since then.

*Which Claude model stood out?*
Users quickly embraced the Claude model family, and Claude 3 Haiku in particular. It took only weeks for Claude 3 Haiku to become a top choice among Clay's customers.

*What did customers use Claude 3 Haiku for?*
They used it to identify leads, to enrich data and to generate highly personalized sales messaging.

*Why that model?*
The case study credits Claude 3 Haiku with an optimal balance of cost-effectiveness and quality. Clay Software Engineer Adam Eldefrawy put the cost side this way: "You can scale and do a lot more volume on Haiku a lot more cheaply than any other model."

*What did customers say about email quality?*
They often reported that Claude was the model that performed best at crafting reliable, personalized email messaging. Mishti Sharma, Clay's Head of Product Marketing, said, "Customers regularly mention that emails generated via Claude sound more human and natural as compared to those written by other LLMs." LLMs are large language models. These statements are customer reports relayed by Clay, and they refer to Claude generally without singling out one model.